**When Claude Code doesn't create your cloud environment**

Normally, a user with no cloud environment gets a default one created automatically by Claude Code's cloud session features. There are two ways this can fail to happen with `claude --cloud`. A CLI older than the automatic creation feature prints "No cloud environment available". An automatic creation that failed produces "Could not create a cloud environment". Whichever message appears, open claude.ai/code and use the environment selector there to add an environment yourself. Members of organizations with personal environments turned off select an organization-shared or self-hosted environment.